`anthropic.BetaVaultArchiveParams` is the third argument of `client.Beta.Vaults.Archive`, the Anthropic Go SDK method for archiving a vault. Vaults are the Claude Managed Agents objects that contain credentials for MCP servers. The struct can be passed empty, since the vault is identified by the ID given just before it.

```go
_, err = client.Beta.Vaults.Archive(ctx, vault.ID, anthropic.BetaVaultArchiveParams{})
if err != nil {
    panic(err)
}
```

The call returns two values; this snippet discards the first and checks the error.